An engineering manager sees a pull-request comment in a Claude remote session's transcript and concludes that the session read it and ignored it. The transcript does not support that conclusion. In the Compliance API's Retrieve remote session messages response, such an entry has a `delivery` object with `type` `queued_notification`, meaning a notification placed in the session's notification queue. It appears whether or not the session has read it.

```json
{
  "type": "queued_notification",
  "origin": "github_webhook",
  "queued_at": "2019-12-27T18:11:19.117Z"
}
```

`origin` says where the notification came from, with `github_webhook` as one example, and it can be null. `queued_at` is the RFC 3339 time at which it was queued, as the server recorded it, and is null when the server recorded no time. She can state that the comment was queued, and when, but not that it was read.